**Our managed laptops hit `AADSTS7000218` when signing in to the Microsoft 365 connector. Do I need to create a client secret?**

No secret is involved. Claude Desktop signs in as a public client, meaning it has no client secret. For the Microsoft 365 connector in Claude for Government, brokered sign-in (through the operating system's account broker) on managed devices fails with Entra error `AADSTS7000218` when the app doesn't allow public client flows.

In the Microsoft Entra app registration, open **Authentication**, set **Allow public client flows** to **Yes**, and select **Save**.

Be aware of a side effect: this setting also permits the device-code sign-in flow, which attackers can abuse for phishing. A Conditional Access policy scoped to **All resources** can block it.